### Who acts when a customer's bucket fails?

*A customer hosts their own EFS bucket. If it breaks, who hears about it, who fixes it, and is watching our inbox enough?*

Under Enterprise Frontier Safeguards (EFS), when a key is revoked or disabled, or a bucket fails its daily check, Anthropic usually emails your platform's organization. The customer isn't the recipient. Passing the news on is your job: tell the customer who holds that key or bucket, and they fix the failure in their cloud account.

Watching the inbox isn't enough, since the email alone can't be counted on. Ask every customer with their own bucket to check that new objects keep arriving in it.